**My instinct is Opus for the agent our sellers use and Sonnet for the one shoppers use. Is that a sensible place to begin?**

Yes. Anthropic's commerce agents guide of September 2, 2026 recommends exactly those starting points for a model sweep, a run of your whole eval suite across candidate models and effort levels. Merchant agents start at Opus because their tasks are analysis-heavy. Consumer agents start at Sonnet because latency weighs more for them. The guide then leaves the final choice to the numbers, noting that Opus 5's lift on cart-driving tasks sometimes justifies its cost difference over Sonnet and sometimes doesn't.